**Glossary: security terms through the products that use them**

The entries below come from Anthropic's "Powered by Claude" directory, a curated list of businesses that use Claude. Each term is illustrated by a listed product, as its listing describes it.

**AI code verification.** Sonar uses this phrase for what its SonarQube platform provides: help for developers in automatically detecting and fixing quality, reliability and security issues. Sonar's listing says that Claude powers its AI features across CI (continuous integration), IDEs and AI agents.

**Mobile EDR.** Endpoint detection and response applied to mobile devices. iVerify, tagged Cybersecurity, offers it on both iOS and Android, covering credential theft, ransomware, malicious apps, smishing and fileless malware.

**PTaaS.** Penetration Testing as a Service is the form of Synack's platform. Sara, whose name stands for Synack Autonomous Red Agent, enhances that platform by fusing autonomous AI with human-in-the-loop analysis for proactive, risk-based security validation. Synack is tagged Cybersecurity.

**Strategic Intelligence Platform.** This is Strider's AI-driven product, also under Cybersecurity. It delivers insights on nation-state risks and competitive threats to corporations and governments.

**Triage.** Sorting findings to decide which need action. Semgrep Assistant, tagged Coding tools and Cybersecurity, gives recommendations for reviewing, triaging and remediating security findings. Its Autotriage suggests which findings can be deferred or ignored, and Semgrep's listing credits it with shrinking backlogs by up to 60% through the elimination of false positives. The Assistant's remediation guidance gives developers code suggestions within their workflow.